# Handoff note for the next Claude Tag network administrator

You are taking over the rules that decide which hosts Claude can contact from our channels and workspaces. Those rules are domain entries, and each one belongs to a Claude Tag Bundle. An entry names hosts and either allows or blocks Claude's network requests to them.

**The API.** Entries are managed through the Claude Tag API. It is in beta, its beta header is `experimental-claude-tag-2026-10-21`, and it is open to Claude Enterprise organizations only.

**Your key.** Set `ANTHROPIC_API_KEY` to an Enterprise Admin API key. The `read:claude_tag` scope lets the key view a Bundle's entries, and `write:claude_tag` lets it change them. Both scopes come on top of the general Claude Tag API prerequisites, so a key with the right scopes is only part of the setup.

**The two IDs.** A Bundle's ID begins with `capp_`, as in `capp_011CZkZjLP1cWxj5EtMmdgbq`. A single domain entry's ID begins with `apr_`, as in `apr_01Tk7mWb4XcQ9dF2yLs8Vn3e`.

**Where entries apply.** A Bundle's entries apply in the channels or workspaces that the Bundle is attached to. When a team wants an entry to cover its channel, attach the Bundle to that channel or its workspace.

**The request you will hear most.** Someone will ask, "Can Claude call this service?" Find out first whether the service authenticates its callers:

- If it needs no credential, as with a status API, add an allow domain entry.
- If it needs a key or password, add a credential to the Bundle instead. Requests that the credential matches need no domain entry.